An e-commerce analytics company has three Google Cloud projects calling Claude Models on Google Cloud (Google managed). Two serve merchants and send user profile IDs, which tell Anthropic which end customer a request is for. The third runs the company's own experiments. An engineer wonders which to register with Anthropic.

The two merchant projects should each be linked in Anthropic's Verification Portal, since linking is for every project that sends requests with user profile IDs. They should be linked only to the Anthropic organization that creates the user profiles. The third project needs no link, and keeping the company's own usage in that separate project is the recommended layout.

The same rule covers AWS accounts on Amazon Bedrock. The choice of organization deserves care, because the company can't unlink a project or account itself.